Noor, a game design student, collected animations of one character in several different sizes, some with a lot of empty space around the figure. She wants them to look consistent on the tiny screen of her Claude desk pet.

GIFs for Anthropic's claude-desktop-buddy device are 96px wide, and heights up to about 140px stay on its 135×240 portrait screen. They should be cropped tight to the character, because transparent margins waste screen and shrink the sprite. Noor trims the empty space for that reason.

The resizing is handled by `tools/prep_character.py` in the anthropics/claude-desktop-buddy repository. She feeds it source GIFs at any sizes, and it produces a 96px-wide set in which the character is the same scale in every state, meaning sleep, idle, busy, attention, celebrate, dizzy and heart.